Ceviche MCP, the Claude plugin for the Ceviche finance operations platform used by venture funds and fund administrators, supports several kinds of question. Users can ask Claude about spend broken down by vendor, entity, project, month or quarter. They can also ask which bills are waiting on approval and who those bills are waiting on, and how a particular bill was allocated across funds.